**Follow-ups that refer to an earlier answer**

"Multiply that by 2" only makes sense if the answer to "What is 5 + 3?" is still in context. On TypeScript Agent SDK 0.2.x, both messages could go to `claude-opus-4-7` through one session object, with a `send()` call and a loop over `stream()` for each, and the previous turn was remembered. That context persistence belonged to sessions from `unstable_v2_createSession` in the V2 API, which release 0.3.142 removed.